**Q: I'd like to build on Claude Sonnet 4.5 since it tracks its remaining context. It's still available everywhere, right?**

No. Claude Sonnet 4.5 is retired on Anthropic-operated platforms. Partner-operated platforms set their own retirement schedules, so its status on Anthropic's platforms doesn't tell you its status with a partner. If you reach Claude through a partner, check that platform's schedule. Anthropic's model deprecations information gives the retirement date and the recommended replacement.

The feature you mean is context awareness, in which the model tracks how much of its context window remains. Claude Haiku 4.5 is the only other model that has it. For an explicit budget, task budgets (beta) are available on models that support them.